Two colleagues at an insurance software company compare notes and find that their instructions for using Claude on Google Cloud don't match. Both assume the other has made a mistake.

They may be reading about different services. Google Cloud sells Claude as two services, each with its own setup, and they differ in who operates Claude.

- **Claude Models on Google Cloud (Google managed):** Google operates the Claude models as part of Google Cloud's Agent Platform, formerly called Vertex AI. You turn on the Agent Platform API, get one of its roles, and are billed for Agent Platform usage.
- **Anthropic managed:** Anthropic operates the Claude API.

Before following any setup steps, the two should find out which service their company has. The Agent Platform steps apply to Google managed, and a company on Anthropic managed follows that service's own instructions.